**Does a new Claude Managed Agent need its own sandbox config?**

Not necessarily. A developer who adds a second or third agent in Claude Managed Agents, where Anthropic runs the agent loop, can run it on a sandbox definition that an earlier agent already uses. Several agents may share the same one. The first setup question is thus whether to reuse or create, and looking for an existing definition comes first. This shared sandbox definition is called an environment.